Marta runs finance operations at a logistics company on the Claude Enterprise plan. She inherited a script that pulls Claude spending every morning and wants to know what it calls and what it needs to keep running.

The script uses the Claude API's Get Cost Over Time endpoint, a legacy report that returns cost in USD across a date range. Results come in time buckets of a minute, an hour or a day, and each bucket can be split by one or more `group_by[]` dimensions, such as model or cost type:

```
GET /v1/organizations/analytics/cost_report?starting_at=2026-03-01T00:00:00Z&group_by[]=model&group_by[]=cost_type
```

Two conditions apply: the organization must be on a Claude Enterprise plan, and the API key must carry the `read:analytics` scope. For anything Marta builds from scratch, `GET /v1/organizations/analytics/cost` is the endpoint to use.